For a retail analytics agent, the rows returned by old database queries are bulky and soon useless, but the record of which queries were run should stay visible. The developer has started pasting a running list of past queries into each prompt in case trimming removes them.

That list is unnecessary under the defaults of tool result clearing (`clear_tool_uses_20250919`), a context editing strategy in beta on the Claude API (header `context-management-2025-06-27`). By default it removes only tool results, so Claude's original tool calls, query text included, remain visible. The option behind this is `clear_tool_inputs`, which controls whether tool call parameters are cleared along with the results. Its default is `false`, written out here for the Python SDK:

```python
context_management={
    "edits": [
        {"type": "clear_tool_uses_20250919", "clear_tool_inputs": False}
    ]
}
```

Switching the option on would clear the query parameters together with the rows.